**`type: aws_secrets_manager`**

`aws_secrets_manager` is the `secret_store` type that makes a self-hosted Claude Managed Agents server write the secrets of new vault credentials to AWS Secrets Manager. Two more settings go with it. `region` names the AWS region, and `prefix` is the name prefix that you reserve for the server's secrets. The block belongs in the server's settings file:

```yaml
secret_store:
  type: aws_secrets_manager
  region: us-east-1
  prefix: cma-server/prod/
```